Claude Cowork, where Claude completes multi-step tasks in a user's files and tools, follows an order of preference for getting work done. Claude reaches for the user's plugins and integrations first. It falls back to the browser when needed, and it uses the screen only as a last resort. Anthropic's reason for the order is that a direct integration is faster and more precise than navigating through the screen.